**I recall the initiating-coverage skill aiming for a short note of about 15 pages. Is that right?**

That figure is too low. In the equity-research plugin of Anthropic's financial-services repository, the skill's Task 5 (Report Assembly) workflow, the step that writes and assembles the final report, directs Claude to produce an initiation report with a minimum of 30-50 pages at 60-80% page density. It also calls for every section to be written in full, and it gives 10,000-15,000 words as the minimum. On density, the same workflow warns against sparse pages and says that every page must have both text and visuals.